**Read-only volume over the memory directory: good idea?**

*I've run containers for years, and my instinct is to enforce this at the mount level. For a read-only memory store in a Claude Managed Agents (beta) self-hosted sandbox, can I mount a read-only volume at its path, such as `/mnt/memory/user-preferences`?*

No, that breaks the session's work item. The worker, the process that downloads stores into your sandbox, creates each store's directory itself when it claims a session. A mount places a directory at that path beforehand, and the worker fails the work item if anything already exists there.

Protect the local files through the agent's tools. Attach the store with `access: "read_only"`, disable `bash` for the agent, and give it no custom tools or MCP servers that write to the sandbox's filesystem.